A community theater's Python tool lets Claude send rehearsal changes to the whole cast. The stage manager wants a way to stop a message, and the developer is choosing between two approaches in the Claude API Python SDK's tool runner (beta): answering the call with `runner.append_messages(message, tool_results)`, or leaving the loop.

They behave differently. After `append_messages`, the tool function still runs and the cast gets the message. A `break` does stop the function, but the call stays pending, so `runner.close()` has to be called before leaving:

```python
for message in runner:
    if stage_manager_rejects(message):  # the app's own check
        runner.close()
        break
```

That ends the run. To refuse one call and let the conversation continue, put the check inside the tool function and return a "user declined" result instead of sending. A manual loop is the recommended design for human approval.